Owen, a developer who works with a screen reader, finds that it slows down whenever Claude Code shows him a colored diff. His colleague has a different complaint about the same colors: they clash with her terminal theme.

Both can turn the coloring off. Claude Code uses a built-in highlighter to color code by language in the diffs, code blocks, and file previews it shows in the terminal. The Boolean setting `syntaxHighlightingDisabled` defaults to `false`, which leaves highlighting on. Set to `true`, it makes Claude Code show all three as plain text:

```json
{
  "syntaxHighlightingDisabled": true
}
```

The key is accepted in any settings file: user, project, local, or managed. Owen puts it in his user settings at `~/.claude/settings.json`.